A signed `compaction` block, the summary returned by Claude API on-demand compaction (beta `compact-2026-09-04`), triggers a 400 when sent back incorrectly. `compaction_block_misplaced` means summarized messages remain in front of it. `compaction_signature_invalid` or `compaction_content_mismatch` means its `signature` or `content` was changed. A validation error like `messages.0.content.0.compaction.citations: Extra inputs are not permitted` means fields such as `citations: null` were added. More than one block is also rejected. Send exactly one block, the newest, first in `messages` and exactly as returned.